# Design note: handling empty fields when importing Claude Compliance API activities

This note covers an importer that copies entries from `GET /v1/compliance/activities` into a table for a dashboard of single sign-on (SSO) activity. Several fields were added to the feed over time, so an empty value can describe the event or merely its age.

**Scope.** The importer keeps three SSO types: `sso_login_initiated` for a flow a user began, `sso_login_failed` for an attempt that did not work, and `sso_login_succeeded` for a completed sign-in. Each may carry `idp_connection_id`, an identifier for an identity provider connection.

**Decision 1: make the connection column nullable and label blanks "unknown".** The reasons for a blank differ:

| Type | Filled value means | Blank can mean |
|---|---|---|
| `sso_login_initiated` | Connection the user was sent to | No single connection was chosen for the user, who may select one on the next page |
| `sso_login_failed` | Connection the sign-in came through | No match with the parent organization's identity provider connections |

On either type the field is also absent from activities that predate it. A failure without the field cannot be counted as unmatched on that evidence alone.

**Decision 2: never require `auth_method`.** On `sso_login_succeeded` it gives the authentication method as "sso" or "unspecified", may be null, and may be missing from activities recorded before it was introduced. Successes are counted by `type` instead.

```python
row = {
    "type": activity.get("type"),
    "created_at": activity.get("created_at"),
    "idp_connection_id": activity.get("idp_connection_id"),
    "auth_method": activity.get("auth_method"),
}
```

**Decision 3: apply the same rule if role grants are added.** On `role_assignment_granted`, `basis` explains automatic grants. It is missing on direct shares, but also on automatic grants recorded before the field existed (September 2026).